Guests of a ski resort ask a chat assistant about lift queues, the lookup runs, and the closing answer never appears. The Go developer had merged printing and tool handling into one pass located below the stop-reason check, so the loop exits before showing the last reply.

A manual tool loop in the Claude API's Go SDK avoids this by walking `resp.Content` twice. The first pass runs on every response and prints text. The second runs only after a `tool_use` stop is confirmed and handles the calls.

```go
for _, block := range resp.Content {
    if text, ok := block.AsAny().(anthropic.TextBlock); ok {
        fmt.Println(text.Text)
    }
}
// pause_turn check: count the resume and continue
if resp.StopReason != anthropic.StopReasonToolUse {
    break
}
for _, block := range resp.Content {
    // handle anthropic.ToolUseBlock cases
}
```

Because printing precedes both checks, text from final responses and from paused ones (`pause_turn`, a server-side tool's iteration limit) reaches the guest.